**`ClearedInputTokens` (Anthropic C# SDK, beta context editing)**

`ClearedInputTokens` reports how many tokens a context edit cleared in a beta Claude API call. The property is read from each entry of `resp.ContextManagement.AppliedEdits`, where `resp` is a `BetaMessage`. `ContextManagement` is a field of its own, apart from the content blocks, and it is nullable. A guard such as the pattern `is { } ctx` therefore comes before the loop.

```csharp
if (resp.ContextManagement is { } ctx)
{
    foreach (var edit in ctx.AppliedEdits)
        Console.WriteLine($"cleared {edit.ClearedInputTokens} tokens");
}
```